The CodeRabbit plugin for Claude Code is free to use and works within any Git repository, according to its Claude marketplace listing. It has one stated prerequisite: the CodeRabbit CLI, CodeRabbit's command-line interface, must be both installed and authenticated before the plugin is used. With that setup done, a user can run `/coderabbit:review` in Claude Code to review code changes.